**Q: First time doing this by hand. My MCP tunnel exists, federation is off. In what order do I handle the token and certificates?**

For an MCP tunnel on Claude Platform (research preview) created without programmatic access, the manual flow goes like this:

1. Open the tunnel's detail page in the Claude Console and click the eye icon next to **Token** to reveal the tunnel token. Treat the value as a secret.
2. Generate a CA certificate yourself and register it on the tunnel.
3. Supply the tunnel token and your server certificate to the tunnel stack, the software you run inside your network, as secrets.

The two certificates go to different places: the CA certificate is registered on the tunnel, while the server certificate goes to your stack. The **Without programmatic access** tab in the Helm or Docker Compose deploy guide covers the deployment itself.